**Q: Is there any integration between Claude Managed Agents and NVIDIA's tooling for sandboxes?**

Yes. Anthropic's Claude changelog announced on Sep 28, 2026 that Claude Managed Agents works with NVIDIA OpenShell. OpenShell can serve as the runtime for self-hosted sandboxes in Claude Managed Agents, and in that role it controls what an agent can access and do. The capability was announced as a public beta: the changelog entry, titled "Claude Managed Agents now works with NVIDIA OpenShell," carries the Beta label and lists API as the account type it applies to.